A data analyst named Tobias is midway through a conversation with Claude Code in VS Code when the sign-in screen appears with the text `The last request was refused`. His first instinct is to sign in again and hope the problem goes away.

Claude Code's recovery step for this message is different. On the VS Code sign-in screen, Tobias selects **Cancel**. He then reads the error shown in the conversation and looks that message up in the Claude Code error reference at https://code.claude.com/docs/en/errors. Its table lists runtime error messages and gives the section or step for each one.

The order matters in practice: **Cancel** comes first, and the lookup uses the conversation's error text. The words `The last request was refused` on the sign-in screen lead only to those two steps.